# Worked example: tracing a spend increase on Claude Platform on AWS

A platform lead notices in AWS Cost Explorer that Claude spend has grown. Cost Explorer shows the aggregated Claude Consumption Unit (CCU) line item, and AWS Marketplace manages the invoicing, so she moves to the Claude Console for detail and signs in with the Admin role.

**Cost.** This page divides spend by model and workspace, and one workspace accounts for most of the rise.

**Usage.** Token counts here are shown by model, workspace, and dimension. She allows a few minutes for the latest requests to show up.

**Logs.** Only the Admin role can open this page. Each entry has request metadata such as time, model, workspace, token counts, and status. Prompts and responses are not included, so she can see when the large requests ran but not what they said.

**Spend limits.** As Admin, she sets a monthly limit on that workspace, and she could set one for the organization as well. The same role lets her request higher rate limits. It is also required for the **Compliance** page, where the Compliance API is turned on, and for the **HIPAA compliance** card on the Data retention page, which is for organizations with an active private offer.

None of the four pages that she used goes through the AWS gateway. Usage, Cost, Logs, and Spend limits reach Anthropic directly and bypass IAM action checks, as does HIPAA compliance. Rate limits, Agents overview, and Compliance behave the same way, except for the **Request higher limits** button, the list of agents, and the **Compliance API** toggle respectively.